A freelance developer has strung together a few AI agents for client projects: one reads the request, another writes code. The setup grew by accident, and he wants a method for deciding how work should pass between the agents.

Among its listed takeaways, the on-demand claude.com webinar "Plan First, Ship Faster: How CodeRabbit Built Agent Orchestration on Claude" offers a practical framework for building orchestration patterns into a builder's own agent workflows. In CodeRabbit's case, orchestration means a layer built on Claude that turns vague requirements into structured, reviewable plans before coding agents start executing. David Loker, VP of AI at CodeRabbit, walks through how that system works and what builders can learn from the architecture. The freelancer can watch to see CodeRabbit's design, then apply the framework to the agents he already runs.